Before a small consultancy adds an outside tool to its client pipelines, its operations lead fills in an inventory of dependencies, and one column asks for each component's license. The new entry is the GitHub Action that her developers want for running Claude Code inside their workflows.

That action is the Claude Code Base Action, referenced in workflows as `anthropics/claude-code-base-action@beta`. It is licensed under the MIT License, and its README points to the repository's LICENSE file for the details. She writes "MIT License" in the column and opens the LICENSE file in `anthropics/claude-code-base-action` to read the terms in full. She also notes that this repository is an automated mirror of the `base-action` directory of `anthropics/claude-code-action`.